**Briefing: Mantic's stated capabilities beside its tools**

"Explore judgemental forecasts" is the tagline of Mantic, which appears in the Claude marketplace and can be added to Claude. According to Mantic's listing, it helps users with five activities. The listing does not assign tools to activities, but the wording of its forecast, dashboard and search tool names lines up with them as follows.

**1. Finding forecasting questions.** The two search tools are `search` and `search_dashboard_questions`.

**2. Inspecting probabilistic forecasts and their reasoning.** The closest name is `inspect_forecast`. Alongside it sit `get_forecast`, `list_forecasts`, `get_forecast_structure` and `get_question_forecasts`.

**3. Exploring curated dashboards.** Three tools deal with dashboards directly: `list_dashboards`, `add_question_to_dashboard` and `remove_question_from_dashboard`.

**4. Reviewing historical forecasts.** Here the matching name is `get_forecast_history`. Two further tools refer to changes in forecasts, `compare_forecast_changes` and `explain_forecast_change`.

**5. Examining cumulative probability distributions.** The forecast tool for this subject is `get_forecast_cdf`, where CDF stands for cumulative distribution function, the function that gives the probability of an outcome at or below each value.

Counted together, the briefing covers 14 tools. Nine belong to Mantic's forecast group, and five belong to its dashboard and search group.